**Q: `NewStreaming` in the Anthropic Go SDK returns one value and no `err`. How would I know if the stream failed?**

Ask the stream once iteration is over. `client.Messages.NewStreaming` takes a context and an `anthropic.MessageNewParams` and returns a stream. You advance it with `stream.Next()`, read each event with `stream.Current()`, and check `stream.Err()` after the loop.

```go
stream := client.Messages.NewStreaming(ctx, anthropic.MessageNewParams{
	Model:     anthropic.ModelClaudeOpus5_6,
	MaxTokens: 1024,
	Messages: []anthropic.MessageParam{
		anthropic.NewUserMessage(anthropic.NewTextBlock("Explain goroutines.")),
	},
})

for stream.Next() {
	event := stream.Current()
	fmt.Printf("%+v\n", event)
}

if stream.Err() != nil {
	panic(stream.Err())
}
```

Leaving out that final check means that stream errors from the Claude API go unnoticed by your code.